**To upgrade Claude models I usually just bump the last digit in the ID string. Any reason to stop doing that?**

Yes. Bumping a digit is guessing, and a Claude model ID must never be guessed or constructed, because an incorrect ID causes an API error. Copy the exact published ID, and prefer the alias whenever one exists, such as `claude-opus-4-8` for Claude Opus 4.8.

For the latest information, consult the Models Overview page or query the Models API. With the Python SDK, this prints the IDs next to their readable names:

```python
for m in client.models.list():
    print(m.id, m.display_name)
```

Take the `id` value from that output and paste it into your configuration unchanged.